The slash-command autocomplete menu in Claude Code changed its click behavior in version 2.1.162. Clicking a command now fills it into the prompt instead of running it immediately, and the user presses Enter to run it. In the same version, `/effort` began to confirm when the chosen level will persist as the default for new sessions. Remote Control also changed: it now shows as a persistent footer pill with a link to the session, replacing its startup message.